# How to bring a design system from a large codebase into Claude Design

A design system is a brand's set of colors, typography, and component patterns. Claude Design, the Claude feature that builds designs and prototypes on a canvas from a conversation, uses it so that new work follows the brand. These steps suit a team whose design system lives in a very large repository.

1. **Check what you are about to import.** An import can be no better than the material it reads. If the codebase is messy or a file is incomplete, the output will show it. Aim for a complete design system that includes styles, fonts, and components.

2. **Consider linking the repository from Claude Code.** For very large repositories, this route helps avoid lag or browser issues in Claude Design.

3. **Sync the design system from Claude Code.** Run this command there:

   ```
   /design-sync
   ```

   It pulls in the design system, so everything built in Claude Design starts from the existing components. It differs from `/design`, the Claude Code command that creates a design on desktop or in the terminal.

4. **Name components in your requests.** Once the system is in place, refer to what it contains, for example "Use the Primary Button component" or "Apply the Card layout pattern."

5. **Inspect the first result on the canvas.** When the output looks inconsistent or incomplete, check the imported code and files, because flaws in them carry through to the design.

Claude Design is on by default on Free, Pro, Max, Ultra, Team, and Enterprise plans. Its activity draws from the same usage pool as Claude Code, and complex projects with large codebases consume more usage.